An agriculture startup reads thousands of soil sensor values through a tool, and those readings crowd Claude's context. The developer's workaround is to hand-write a separate summary tool for every question that farmers might ask.

With programmatic tool calling on the Claude API, Claude writes that logic itself. It produces Python code that can hold multiple tool calls along with preprocessing and post-processing steps, and it runs the code in a sandboxed container through code execution. Each time the code calls the sensor tool, your application provides the result and the code continues. Those intermediate results are not loaded into Claude's context window. Once all code execution completes, Claude receives the final output and carries on with the task.

To use it, add the code execution tool (`code_execution_20260120` or later) and give the sensor tool `"allowed_callers": ["code_execution_20260120"]`.